A member of a self-serve Claude Enterprise organization can be cut off while plenty of prepaid credits are still unspent. That happens when spending reaches a spend limit, either the one set for that individual or the one set for the whole organization. Leftover credits don't override the cap. An Owner can change the limit whenever needed, and raising it is how usage resumes.